**Does the fail-closed `.catch` pattern in Claude Code mods work for prompts and config changes too, or only tool calls?**

It also fits guards on `prompt.submit` and `config.set`. The handler keeps the shape used for `tool.call`: return `next(e)` when `next.called` is true, and otherwise return that event's refusal. The key differs, with `drop` for `prompt.submit` and `deny` for `config.set`. Below, `promptGuard` and `configGuard` are your hook functions:

```javascript
on('prompt.submit', promptGuard).catch(async ($, e, next) => {
  if (next.called) return next(e)
  return { drop: 'The prompt guard failed' }
})

on('config.set', configGuard).catch(async ($, e, next) => {
  if (next.called) return next(e)
  return { deny: 'The config guard failed' }
})
```